The Claude VS Code extension can answer questions about two parts of a user's editor session. The first is the recent commands that the user ran in VS Code's integrated terminal, together with the output those commands produced. The second is the set of files the user has open in tabs. Anthropic announced this on December 13, 2026, and states that it is not available in some setups, including third-party providers or with telemetry turned off.